**What makes a good tool description? Mine are accurate, yet tool selection is still off.**

*With the Claude API I have `send_email` ("Sends an email") and `send_sms` ("Sends a text message"). Claude emails when I wanted a text, and a third tool is never used at all.*

Accuracy isn't enough. Your descriptions say WHAT each tool does but not WHEN to use it, and that kind of ambiguity is the likely reason Claude picks one tool over the one you intended. Rewrite them so they differ by situation, for example "Use for short, urgent alerts" versus "Use for long messages that can wait."

The unused third tool is a separate symptom. Look through your tool list for duplicate names, because a name collision is a likely cause. If its schema is overly generic, add `input_examples`.